Rule R2, standard scope preservation, in the social studies reference of Anthropic's `k12-lesson-differentiation` skill requires every level of a differentiated lesson to address the original standard. Each element of the standard stays in play across all levels, "including the hard cases." The reasoning given is that a standard's hardest cognitive demand is exactly what below-level students most need to encounter with scaffolds.